A grocery delivery company already streams telemetry into its own collector, and a developer asked to produce readable Cowork and Claude Code conversations wonders whether to extend that pipeline or call something else. Anthropic recommends the Compliance API on Claude Platform for retrieving session content. Its session endpoints, `/v1/compliance/apps/sessions/local` and `/v1/compliance/apps/sessions/remote`, are queried over HTTPS with an existing Compliance Access Key that has the `read:compliance_user_data` scope, and they serve Claude Enterprise organizations only. OpenTelemetry-based alternatives exist for two products: Cowork's OpenTelemetry logging and Claude Code monitoring. With those, an admin configures an OTLP endpoint and content-capture settings, data is pushed to a collector and storage that the company runs, and tool inputs arrive as truncated summaries.